**Baseline first, reminder second**

Before adding any prompt that urges an executor model to seek advice, log the turn of its first unprompted call to Claude's advisor tool (beta header `advisor-tool-2026-03-01`). That measurement matters because a reminder can trigger an early consult that displaces a better-timed one. An executor that dependably begins calling at some turn N should be given until after that turn before the reminder fires. In Anthropic's Python nudge loop, the constant to adjust is `NUDGE_TURN`, whose default of 2 should be replaced by a number above N in that situation.